**I dropped `FORMS.md` into my Agent Skill's folder next to `SKILL.md`. Is that enough for Claude to use it?**

Point to it as well. Claude accesses bundled files (Level 3 content, loaded as needed) only when they are referenced, so add a line to `SKILL.md` like this:

```markdown
For advanced form filling, see [FORMS.md](FORMS.md).
```

After the Skill triggers and Claude has read `SKILL.md`, it can follow that reference and read `FORMS.md` with an additional bash command. On a task that needs no form filling, such as plain text extraction, Claude can leave the file unread. Scripts are reached the same way: mention one such as `fill_form.py` in the instructions, and Claude executes it through bash and receives its output.